**Restrict to your organization**, the Team plan toggle for Claude Tag, doesn't always require sign-in in Slack Connect channels (channels your workspace shares with another company), for the other company's people or your own. To stop Claude from answering there, go to **Claude's access > Channels**, open the **Slack** page, and on its **Advanced** tab set **How should Claude work in channels with guests** to **Restrict**. Repeat this on each workspace's or channel's page that has its own value. Claude then also stops replying in the channels with guests that those pages cover.